**`Ctrl+B` during a move to the background**

`Ctrl+B` turns a shell command that Claude is running in the foreground into a background command. It matters when you press `←` to background a Claude Code session and open agent view (research preview): the foreground command stops when the session moves, and Claude may run it again in the background session. Press `Ctrl+B` while Claude Code is still waiting to keep the command running. Foreground subagents restart from the beginning if you press `←` again while they're running.